The `retry` field is part of the server-sent events (SSE) standard and tells a client how long to wait before reconnecting. Under SEP-1699, a Model Context Protocol proposal created on 2025-10-22, a server on the Streamable HTTP transport SHOULD send an SSE event with a `retry` field so that clients do not reconnect or poll excessively. Clients MUST respect the field. SEP-1699 is a Final, historical record, and the current MCP specification is authoritative.